**My federation rule already checks the SPIFFE ID. Isn't `audience` redundant?**

No. In Workload Identity Federation for the Claude API, a rule with no `audience` matcher accepts a JWT-SVID (a signed SPIFFE identity token) no matter which audience it was issued for. That includes tokens the workload requested for relying parties unrelated to Anthropic.

Put `audience` in the `match` block of every rule:

```json
{
  "match": {
    "subject_prefix": "spiffe://prod.example.com/ns/inference/sa/worker",
    "audience": "https://api.anthropic.com"
  }
}
```

Then request that identical value when fetching the token, either in spiffe-helper's configuration or in your Workload API call. With both sides aligned, Anthropic turns away SVIDs that were issued for other relying parties.